**Q: Half my vendor bills are paper that I snap with my phone, and the rest land in an inbox. Can Claude for Small Business deal with that mix?**

It can, through the `ap-processor` skill, which works the bill pile end to end. AP here means accounts payable. The skill reads bills and vendor statements from your AP inbox, and it also reads them from uploaded PDFs and phone photos. From each one it pulls out the vendor, amount, due date, and line detail. As with every workflow in the Claude for Small Business plugin, it starts in approval mode, so nothing pays until you say so.